The final entry in a request is the wrong spot for a cache breakpoint if that entry is a turn-scoped system message, meaning one with `clear_at: "next_user_message"`. Once cleared by a later user message, it is never part of a cache key, so a breakpoint on it could never match. In a Claude Messages API tool loop using this beta (header `mid-conversation-system-clear-at-2026-08-21`), the breakpoint moves back to the preceding `user` message, where the last `tool_result` block carries `cache_control`:

```json
{
  "type": "tool_result",
  "tool_use_id": "toolu_03",
  "content": "...",
  "cache_control": { "type": "ephemeral" }
}
```